**Q: New to this plugin. Each SaaS finding in a claude-for-legal review gets one risk rating, doesn't it?**

Each gets two. The saas-msa-review skill in Anthropic's claude-for-legal repository calls this dual severity and applies it to every SaaS-specific finding. The first axis is legal risk: 🔴 Critical, 🟠 High, 🟡 Medium or 🟢 Low. The second axis is business friction: 🔴 Blocks deals, 🟠 Slows deals, 🟡 Confuses customers or 🟢 Invisible. A single clause can therefore rate Low on legal risk while rating Blocks deals on business friction, and the review shows both ratings.